How long does the server certificate have left on a Claude Enterprise MCP tunnel deployed with Helm? The tunnel's page in claude.ai won't say: with a setup token or your own CA (certificate authority), the date is kept in the install. This pipeline prints it:

```bash
kubectl -n mcp-tunnel get secret mcp-tunnel -o jsonpath='{.data.tls\.crt}' | base64 -d |
  openssl x509 -noout -enddate
```

It decodes `tls.crt` from a secret whose name and namespace are both `mcp-tunnel`, or your own install name if you chose a different one.